# Design note: worktree hooks and session cleanup in Claude Code

**Context.** Claude Code isolates a background session's edits in a git worktree. A team on another version control system can configure a `WorktreeCreate` hook so that Claude isolates edits the same way. This note covers how that choice affects cleanup through `claude rm <id>` and through agent view (`claude agents`, research preview), where `Ctrl+X` twice deletes a session.

**The message to expect.** `claude rm` can report `files that weren't checked against a repository`. It does so when files remain in a worktree directory that a `WorktreeCreate` hook manages, or in one that isn't inside any git repository. The first step is always to copy out files worth keeping.

**How the hook setup changes the options.** Removing the directory by hand and rerunning `claude rm <id>` applies to every setup. What agent view adds depends on the hooks:

1. *Both hooks.* When `WorktreeCreate` manages the directory and a `WorktreeRemove` hook exists, `Ctrl+X` twice on the row tries to remove the directory with that hook.
2. *`WorktreeCreate` only.* Manual removal plus a second `claude rm <id>` is the sole path.
3. *No managing `WorktreeCreate` hook.* `Ctrl+X` twice discards the files.

A team that adds `WorktreeCreate` and wants a cleanup path from agent view needs `WorktreeRemove` as well.

**A difference to teach.** The two deletion routes aren't interchangeable. Agent view removes a worktree Claude created even when it holds uncommitted changes, so people should commit first. `claude rm` keeps such a worktree, and the session's row, while uncommitted changes exist.